The CLI sign-in's access token can authenticate a cURL request for structured outputs (schema-following responses) on the Claude API. It is inserted into the `Authorization` header, which accompanies `anthropic-version: 2026-10-21` and `content-type: application/json`. A Developer API key can be sent in place of the token. A workload such as a CI job uses a token from Workload Identity Federation instead.

```bash
curl https://api.anthropic.com/v1/messages \
  -H "content-type: application/json" \
  -H "Authorization: Bearer $(ant auth print-credentials --access-token)" \
  -H "anthropic-version: 2026-10-21" \
  -d '{
    "model": "claude-opus-5-6",
    "max_tokens": 1024,
    "messages": [{"role": "user", "content": "Extract the name: Regards, John Smith"}],
    "output_config": {"format": {"type": "json_schema", "schema": {
      "type": "object",
      "properties": {"name": {"type": "string"}},
      "required": ["name"],
      "additionalProperties": false
    }}}
  }'
```